After a default pass of tool result clearing on the Claude API, the prompt still shows the tool calls that Claude made, while the old results of those calls are gone. A developer who wants the call parameters removed as well can turn that on in the `clear_tool_uses_20250919` strategy of context editing (beta, header `context-management-2025-06-27`). The switch is `clear_tool_inputs`, which is `false` unless set. This Python argument clears both parameters and results:

```python
context_management={
    "edits": [{"type": "clear_tool_uses_20250919", "clear_tool_inputs": True}]
}
```